The `rbac_group_ids` filter of the Usage and Cost Analytics API is unavailable in any request that groups by project or project tag, and the `rbac_group_id` grouping dimension is excluded in the same way. Combining them returns a `400` error. The filter is spelled `rbac_group_ids[]` in cURL, `rbacGroupIds` in Java, `rbacGroupIDs` in PHP, `RbacGroupIds` in C# and `RBACGroupIDs` in Go. Project and project tag grouping is a beta feature that uses the header `analytics-usage-cost-2026-08-24`.